While dragging points on a regression scatter that Claude built in his Claude.ai chat, a software developer studying statistics spotted something odd. The influence halo, which marks the point that the fit depends on most, reacted to sideways moves far more than to upward ones. His instinct was to open another tab and search for a derivation.

He can stay in the conversation and ask Claude for the math behind what he noticed:

```
The influence halo grew when I moved the point sideways but barely changed when I moved it up. Show me the leverage formula and where horizontal distance shows up in it.
```

Claude builds a second visual below that shows the formula in action. The request states the observation first and then names the piece of math that he wants connected to it.